**Cited answers across many contract documents**

When a payer or provider has a question whose answer lies across a corpus of contract documents, Anthropic's Claude for Healthcare plugin offers a way to get that answer backed by verified citations. The skill responsible is called `contracts` and is located at `skills/contracts`. It loads only when relevant, and it falls under the plugin's notice that coverage decisions should not rest on the plugin without qualified human review.